**When a hand-edited pattern is the only gate**

A furniture retailer writes product descriptions from EC2 instances and operates several AWS accounts. The team lead worries that one careless edit to a text pattern could let the wrong account call the Claude API, and currently relies on a colleague rereading every change.

The instances authenticate with Workload Identity Federation (WIF): AWS STS `GetWebIdentityToken` issues a signed identity token, and a federation rule decides whether Anthropic accepts it. The pattern in question is the rule's `subject_prefix`. A rule can also carry a `condition` written in CEL. The token has a claim named `https://sts.amazonaws.com/` that contains an `aws_account` field, and a `condition` matching that field pins the rule to one AWS account ID.

This adds a second check against a misconfigured prefix. The `subject_prefix` should still hold the full role ARN with no trailing `*`.